Hana, a tech lead, gave her reviewer role a short list of tools. Then she noticed that a parallel Claude session built from that role could edit files and message other sessions, neither of which she had listed.

This is expected in Claude Code's experimental agent teams (enabled with `CLAUDE_CODE_EXPERIMENTAL_AGENT_TEAMS=1`), where a lead session spawns teammates. A teammate spawned from a subagent definition is limited to the definition's `tools` list, with specific additions. Read, Write, and Edit are added when the definition has persistent memory enabled. An in-process teammate, the kind opened from the agent panel rather than in its own pane, also receives `SendMessage`. In a session that has the Task tools, it gets `TaskCreate`, `TaskGet`, `TaskList`, and `TaskUpdate` as well.

To explain the file editing, Hana checks whether her definition has persistent memory turned on.